Daily, weekly and monthly are the three periods that a spend limit increase request in the Claude API can carry. They are written as lowercase strings:

```
"daily"
"monthly"
"weekly"
```

Together these values form the `SpendLimitPeriod` type, and the `IncreaseRequestApproveResponse` object reports whichever one applies in its `period` field.